**Operator runbook: the change window for workload authorization grants**

Scope: a self-hosted Claude Managed Agents deployment turning on workload authorization grants (beta), which let the server obtain an OAuth access token for each agent. The server's operator repeats this runbook once for each MCP server, in the order shown.

1. **Other owners first.** The owners of the authorization server and the MCP server set up their servers to accept grants.
2. **Fit check.** List agents through the API, then read a server's `info`-level log and find that call's `/v1/agents` `request` line.

   | What the log shows | Action |
   |---|---|
   | Status `200`, no `workspace` field | Continue |
   | Line missing, or another status | Fix the call or the log level, then try again |
   | `workspace` field present | Stop, because these steps can open other hosts |

   In the last case, consult the rules for `config.mcp.allowed_hostnames` in the documentation in your release's archive.
3. **Settings file.** Allow the hosts and list the authorization server. Get both owners' confirmation beforehand that no port needed for grants has a service that trusts requests from your network, and stop if either can't give it.
4. **Host entry review.** Check every entry. Look at the environment as well: when `CMA_MCP__ALLOWED_HOSTNAMES` is set, even to an empty value, it overrides the list in the file, so change the variable too.
5. **Restart.** Restart your servers.

Close the window only when each server has logged all three items:

- your `mcp.allowed_hostnames` list
- `workload authorization grants are signed`
- `cma-server listening`